**Clearing a margin full of feedback**

Mei's thesis chapter came back from her supervisor with two dozen notes in the margin. For each one she has been finding the sentence, revising it, and typing a reply to say what she did.

Comment-driven editing in Claude for Word handles that loop. The add-in, generally available on Pro, Max, Team, and Enterprise plans, reads the comment threads in the document and understands what text each thread is anchored to, meaning the passage the comment is attached to. Mei can ask, "Work through my open comments," and Claude takes them one by one.

For each comment, Claude edits the anchored passage and replies to the thread with a note explaining what it did. A single thread can be targeted too, with a prompt in the style of "Address the comment on the liability section."